**Q: Do I have to list every model by hand before a self-hosted Claude Managed Agents server can use it?**

No. The server has a built-in model catalog, and `models.settings` has no default, so you write it only to change that catalog. It is a map keyed by model ID, and each entry either modifies a model that is already in the catalog or adds a new one.

For a model already in the catalog, include just the fields you want to change, because every field you leave out keeps its built-in value. The setting is file only, with no environment variable. This entry adds a model:

```yaml
models:
  settings:
    acme-sonnet:
      fast_supported: false
```

An added model needs `fast_supported` unless its ID is a known model's ID followed by a hyphen and more text.